**Diagnosing a failed join by the Claude Meetings assistant**

If the Claude Meetings assistant never makes it into a meeting, Anthropic's Compliance API logs a `meeting_assistant_updated` activity with the `action` value `join_failed`. Only records with that action explain the failure, using a code from this set: `not_admitted`, `wrong_account`, `verification_challenge`, `audio_check_failed`, `assistant_error`, `stopped_before_join` or `unspecified`. In the output of `GET /v1/compliance/activities`, the code is found under `join_failure_reason`.